**We standardized on Claude Mythos. Which AWS or Azure route keeps automatic refusal retries?**

*Procurement offers both Bedrock variants, Claude Platform on AWS, or Azure-hosted Foundry. We want the SDK to retry refused calls on another model.*

That feature is client-side fallback, beta SDK middleware for the Messages API, and only the two Bedrock options list Mythos models for it. Claude Platform on AWS and Microsoft Foundry (hosted on Azure) list none. The Bedrock lists differ by version:

| Platform | Mythos models listed |
| --- | --- |
| Amazon Bedrock | Claude Mythos 5.1, Claude Mythos 5 |
| Amazon Bedrock (bedrock-runtime) | Claude Mythos 5.2, Claude Mythos 5.1 |

Claude Mythos 5.1 is the only version on both. Mythos 5.2 points you to bedrock-runtime, and Mythos 5 points you to Amazon Bedrock.